**Surely Anthropic wouldn't act against my entire org because of a single bad user?**

I assumed enforcement on the Claude API always targets the person who misbehaved. We haven't set up user profiles.

**Answer:** That assumption is unsafe. Anthropic runs automated safety classifiers over API traffic, and without user profiles every end customer's request arrives under your organization. The most that separates those requests is `metadata.user_id`, a free-text field. In that setup, one end customer can trigger an enforcement action that applies to your organization as a whole. User profiles change this: you create one for each end customer and send its ID on their requests, so a restriction or ban can apply to that profile alone.